An online electronics shop wants to send easy customer questions to a cheaper Claude model and hard ones to a bigger model. To test the idea, an engineer runs it on the collection of tricky tickets the team keeps for evals. Everything goes to the big model, and the bill rises.

The test set caused that outcome. A difficulty-router, the component that predicts how hard a request is and picks a model accordingly, defeats itself on a hard subset. All requests route to the big model, and the routing overhead is paid for nothing.

A router's savings exist only on the full traffic distribution, so it can be priced only there. The engineer needs an eval that reflects the shop's whole mix of questions, easy ones included. Any projected savings also remain paper-only until the predictor that judges difficulty has itself been tested.